Why would a session lose the effort level stored on its agent? In the Claude Managed Agents beta, this happens when the session overrides the model and says nothing about effort. The override isn't merged with the agent's settings: it takes the place of the complete `model` object. The fix is to state the level again within the override, setting `effort` next to `id`, as in `{"id": "claude-opus-5-5", "effort": "low"}`. The stored agent keeps its own setting.